Organization-wide scope on a personal key or service account key leaves one detail for the user of the Claude Platform `ant` CLI to supply: the workspace in which the command runs, written as a `wrkspc_...` ID. It can go on the command line, as in this request to `claude-opus-5-6`:

```bash
ant messages create --workspace-id wrkspc_01... --model claude-opus-5-6 \
  --max-tokens 1024 --message '{role: user, content: "Hello, Claude"}'
```

To have the CLI pick up the ID without a flag, set `ANTHROPIC_WORKSPACE_ID`.